**My OAuth app never got a client secret. What do I put in `token_endpoint_auth`?**

*I'm filling in the `refresh` block of an `mcp_oauth` vault credential for Claude Managed Agents and assumed a secret was mandatory.*

It isn't. An app without a secret is a public OAuth client, and it uses the `none` type:

```json
"token_endpoint_auth": { "type": "none" }
```

Only confidential clients, the ones that have a secret, supply `client_secret`. They choose the type by how the secret is sent to the token endpoint. `client_secret_basic` sends it through HTTP Basic auth:

```json
"token_endpoint_auth": { "type": "client_secret_basic", "client_secret": "..." }
```

`client_secret_post` sends it in the request body:

```json
"token_endpoint_auth": { "type": "client_secret_post", "client_secret": "..." }
```

The `client_secret` field is write-only, so API responses never return it.